Four placeholders remain in the install notes of an engineer at a sailing-charter agency: a version number and three hashes. A registry browser is open in another tab and seems like the quickest place to copy them from.

For a Claude Enterprise MCP tunnel, the chart version and the three digests come from the MCP tunnel releases page. The registry is the wrong place because older signed releases also pass the signature check, so a passing check doesn't show which release was picked.

The digests identify the Helm chart, `tunnel-gateway`, and `tunnel-client`, and each starts with `sha256:`. They replace `<chart-digest>`, `<gateway-digest>`, and `<client-digest>` in the cosign verification, and the same values go into later commands. The releases page has one more use: if the signing identity changes, it gives the new value for `--certificate-identity-regexp`.